**A leftover word on screen after a Claude stream resumes**

Suppose an app trims the final word from its saved text and asks Claude to continue an interrupted Messages API reply. The user can still see the trimmed word. If the continuation starts with that word, appending it would show the word twice, and if it starts with another word, the old one no longer belongs. The fix is to swap the on-screen text for the joined reply once both parts are combined. Resumption of this kind covers text only and requires Claude 4.6 or a later model.